**My manager reads only the top of any report. How does the output of the marketing plugin's SEO audit begin?**

An audit from the `/seo-audit` skill in Anthropic's marketing plugin opens with an executive summary. The skill tells Claude to write 3-5 sentences on the site's overall SEO health and to highlight three things in them. One is the site's biggest strength. Another is the top 3 priorities that will have the most impact. The third is an overall assessment, chosen from strong foundation, needs work, or critical issues. The keyword, on-page, technical and competitor tables come after this summary.